How does Anthropic know it has reached the real proxy, and does it need the private keys for that? A developer at a museum asks this while connecting Claude to the collection database kept in the museum's network.

With an MCP tunnel in Claude Enterprise, which links Claude to internal MCP (Model Context Protocol) servers, the check happens in the TLS session between Anthropic and the museum's proxy. The proxy presents a server certificate, and Anthropic verifies it against the tunnel's certificate authority (CA) certificates. Only CA certificates that are neither revoked nor expired count. If a tunnel has no CA certificate at all, Anthropic doesn't connect to it.

Both private keys, the CA's and the server certificate's, remain with the museum. They need guarding: either key combined with the tunnel's connect token lets an attacker impersonate the proxy.